`hookSpecificOutput.updatedToolOutput` is the field through which a PostToolUse hook in Claude Code replaces a tool's output. Before version 2.1.121, this replacement worked only for MCP tools. Since 2.1.121, PostToolUse hooks can use the field to replace tool output for all tools.

```
hookSpecificOutput.updatedToolOutput
```